An IT helpdesk agent, built through Claude Platform on AWS, needs to search a company wiki behind a private MCP server with no public address. The developer reasons that moving the agent's commands inside the network will open the way.

In Claude Managed Agents (beta), Anthropic connects to the agent's MCP servers; the self-hosted worker program that executes bash and file tool calls doesn't. The feature for reaching a private MCP server is an MCP tunnel, which is in research preview and needs an access request.

MCP tunnels are available only on the Claude API. Neither Claude Platform on AWS nor Claude Models on Google Cloud (Anthropic managed) has them, and choosing a cloud environment or a self-hosted sandbox doesn't change that. To use a tunnel for the wiki, the developer builds on the Claude API, where it works with either environment option.